Managing promotions, tracking orders and checking which products are selling can all be done "without leaving the chat" in Claude, according to one marketplace listing. These abilities serve users who want to sell their custom products online or run a campaign. They belong to the Fourthwall plugin for Claude, which also lets users make custom apparel and merch.